The Claude desktop app on Linux (beta) appears as **Claude** in the application launcher, and it can also be started from a terminal:

```bash
claude-desktop
```

After launch, the user signs in with an Anthropic account. Sign-in works as it does on macOS and Windows, either with a claude.ai subscription or through the organization's SSO (single sign-on).